**CRM of record: which system the Small Business plugin reads**

The CRM of record, in Anthropic's Small Business plugin, is whichever CRM is connected. The file `crm-of-record.md` treats HubSpot, Monday.com, Salesforce and Zoho CRM as peers. If two of them are connected, the owner names one through the Step 5 multiple-choice of the router, the part of the plugin that picks the right skill from a plain-English request. The skill then says which CRM it is using and reads only that one for the lead pool and pipeline totals.